# Pairing a single workspace inside a Slack Enterprise Grid

Claude Tag is the feature that lets people mention `@Claude` in Slack. It runs through a pairing, which links a Slack workspace or an Enterprise Grid to one Claude organization. When a Slack Org Owner or Org Admin sends `@Claude connect` in a Grid workspace, Claude replies with two codes. The code beginning `workspace_` pairs only the workspace where the message was sent, and that pairing decides which Claude organization's settings and billing apply in the workspace's channels.

By default, two groups in the Grid can then use Claude under that organization. Members of the paired workspace can use it in channels that belong to that workspace alone. They don't need a Claude account, and belonging to other Grid workspaces as well doesn't exclude them. People from unpaired workspaces can also reach Claude, under certain conditions, in a channel shared with the paired workspace. An admin who wants only people in the Claude organization to use Claude has to restrict who can use Claude.

On Claude's Enterprise plan, launching setup for a single workspace has a side effect: it turns on that workspace's own enable switch. This matters for **Respond in all channels**, the switch at the top of the **General** tab on the **Slack** page in Claude Tag admin settings. It sets the default for every workspace and channel, but turning it off doesn't stop Claude where a workspace's or channel's own switch is on. A workspace launched this way therefore keeps getting answers. Direct messages from members who have connected a Claude account aren't affected by **Respond in all channels** either.